After running a custom tool on behalf of a subagent in a Claude Managed Agents (beta) multiagent session, the client has to hand the output back. It posts an event to the session with `client.beta.sessions.events.send` (Python SDK), just as it would post a tool confirmation. The ID of the custom tool call is enough for routing; the originating thread's `session_thread_id` is not sent back. That ID goes in the `custom_tool_use_id` field of a `user.custom_tool_result` event.